**Q: So this is driving me a little nuts. I turned on streaming for my Claude tool calls, and the arguments stall, then a pile of text shows up all at once, then it stalls again. Is something broken?**

Nothing is broken; that pattern comes from the Anthropic API's default JSON validation. While Claude generates tool arguments, the API holds the chunks back until a complete, valid top-level key-value pair is ready. The pause is the buffering, and the burst is all the chunks for that pair being released together.

If the pauses hurt your user experience, fine-grained tool calling removes them. You enable it by setting `eager_input_streaming` to `True` on the tool. It disables API-side validation, so your code must then handle invalid JSON.